**Annotated prompt: telling Claude how to combine chunk summaries**

In meta-summarization, a long legal document (or a set of related ones) that surpasses Claude's context window is cut into chunks. Every chunk gets its own summary, and a last request merges them. Below is that last request in the Python SDK with Claude Opus 5.6. `chunk_summaries` is the list of per-chunk summaries, and `details_to_extract_str` is the newline-joined list of aspects to cover.

```python
final_summary_prompt = f"""
You are looking at the chunked summaries of multiple documents that are all related.
Combine the following summaries of the document from different truthful sources into a coherent overall summary:

<chunked_summaries>
{"".join(chunk_summaries)}
</chunked_summaries>

Focus on these key aspects:
{details_to_extract_str}

Provide the summary in bullet points nested within the XML header for each section. For example:

<parties involved>
- Sublessor: [Name]
// Add more details as needed
</parties involved>

If any information is not explicitly stated in the document, note it as "Not specified". Do not preamble.
"""

client = anthropic.Anthropic()
response = client.messages.create(
    model="claude-opus-5-6",
    max_tokens=16000,
    system="You are a legal expert that summarizes notes on one document.",
    messages=[{"role": "user", "content": final_summary_prompt}],
)
summary = next(block.text for block in response.content if block.type == "text")
```

1. **Input wrapper.** The joined chunk summaries sit inside `<chunked_summaries>` tags.
2. **Focus list.** The details to extract follow the summaries.
3. **Output shape.** Bullet points are nested in one XML header per topic, with `<parties involved>` as the sample.
4. **Gaps.** Anything not explicitly stated is to be marked "Not specified", and the reply is to have no preamble.
5. **Role.** The system prompt casts Claude as a legal expert summarizing notes on one document.
6. **Extraction.** The `next(...)` expression filters content blocks by `type` and takes the first text block.

One production requirement lies outside this code. Because summary errors could create legal liability for your organization or clients, provide a disclaimer or legal notice saying that the summaries are AI-generated and should be reviewed by legal professionals.